**Q: Our platform team already runs an LLM gateway that speaks the Anthropic Messages API and holds our AWS credentials. Since the models are on Bedrock, I should set up Claude Desktop on 3P with Amazon Bedrock, correct?**

A: In your situation, configure Claude Desktop on 3P with the gateway provider instead of Amazon Bedrock. That is the route for an organization already operating an LLM gateway that uses the Anthropic Messages API.

The gateway keeps the AWS credentials, and the app authenticates only to the gateway. No per-device prerequisite applies. Per-user identity is handled at your gateway.

A related but separate case is an authenticating proxy in front of Amazon Bedrock. That one uses identity provider sign-in (`inferenceIdpOidc`), where the proxy calls Amazon Bedrock with its own AWS credentials.